**Surely the conflict means my first try worked?**

*First Create a plugin call vanished, second returned `409 plugin_name_taken`. I read that as "already done" and grab the ID. Claude Platform Plugins API. Reasonable shortcut?*

It skips a needed step. The conflict shows that the name is in use, which doesn't prove your first attempt is what created the plugin. Get the plugin named in `details.plugin_id` and test two things. It must be yours, meaning `created_by` is an `api_actor` with your key's `api_key_id` (also compare `release_notes` if the key is shared or the ID is unknown). Its `created_at` must not be earlier than your first attempt, with some allowance for a difference between your clock and the server's. Adopt the plugin only when both hold.